**Practice problem: mapping four old records for Linked billing**

Larkspur, a fictional writing tool, is adding Linked billing (beta, Claude API) so that customers' Claude organizations pay for usage. It already keeps user profiles, which are records in Larkspur's own organization that stand for customers. It has no per-person profiles and doesn't resell API access, the two cases that would change the profile to create.

| Customer | Existing profile | How the customer says its teams use Claude |
| --- | --- | --- |
| A | One, in use | One organization |
| B | One, archived | One organization |
| C | One, in use | Two teams, two organizations |
| D | One, in use | Four teams, one organization |

**How many profiles must Larkspur create?**

*Solution.* Two.

- **A:** none. An existing profile can be linked, and it keeps its ID and usage history.
- **B:** one. Archived profiles can't be linked.
- **C:** one. In a single app a profile links to only one organization, so the second organization needs its own.
- **D:** none. An organization links to only one profile in the app, so all four teams use the same one.

**Why did Larkspur fill in the third column before any link?** The customer picks the organization while approving. Suppose C's second team picks the organization that C's first profile already links to. Anthropic refuses that approval with `user_profile_already_linked`.

**Why does the mapping matter for billing?** Larkspur's back end sends every billed request as Larkspur's own operator service account, whichever customer it serves. The sender is therefore the same each time, and the profile ID on the request is what tells Anthropic whom to bill.